For a join call to satisfy wrapper validation in `@zoom/meetingsdk-react-native`, it has to say which Zoom meeting to join and what the participant is called. The partner-built Zoom plugin for Claude states this in the notes to its React Native "Join Meeting Pattern" example: "`meetingNumber` and `userName` are required by wrapper validation." In code, both are fields of the object handed to `joinMeeting`:

```tsx
const zoom = useZoom();

await zoom.joinMeeting({
  userName: 'participant-name',
  meetingNumber: '123456789',
  password: 'meeting-password',
  userType: 1,
});
```